Carla tweaks the wording of her spinner text, saves the file, and notices two things in her open Claude Code session: the new text appears without a restart, and her tool-call counter has dropped to zero.

Both come from hot reloading. Her code is the hooks module of a Claude Code mod (v2.1.287 or later), the file of event handlers, called hooks, that a mod plugin points to. She started an interactive session with `claude --plugin-dir ./first-mod`. When the hooks module's code changes and is saved during such a session, Claude Code hot-reloads the module, and a transcript line says `first-mod` reloaded and lists its hooks.

```javascript
let calls = 0

export function register(on) {
  on('tool.call', async ($, e, next) => {
    calls += 1
    return next(e)
  })
}
```

Each reload runs `register` again, so `calls` resets to `0` and the count starts over.